**Q: I've run appeals for years, and the tax wording is always the part I worry about. If Claude drafts the letter, can I treat that language as settled?**

The Claude Academy tutorial "Plan a year-end campaign with Claude" points the other way. In its example, Claude in Claude Cowork drafts a year-end appeal for a nonprofit's operations lead. Before that appeal goes out, Claude flags the tax wording and marks it for an accountant to confirm. The confirmation is the accountant's job in that scenario, and Claude's part is raising the item while the appeal is still unsent. In the same pre-send stage, Claude also says it can't find a source for one impact number.